**Q: Raw JSON schemas for Claude structured outputs: beta anywhere? Planning a move off the direct API.**

The feature, which makes Claude's response follow a plain JSON schema sent with the request, is marked stable on each of these platforms:

- Claude API
- Amazon Bedrock
- Amazon Bedrock (bedrock-runtime)
- Claude Platform on AWS
- Claude Models on Google Cloud (Anthropic managed)
- Claude Models on Google Cloud (Google managed)
- Microsoft Foundry

Both Bedrock entries and both Google Cloud arrangements are covered, so choosing between bedrock-runtime and Amazon Bedrock, or between Anthropic managed and Google managed, doesn't change the feature's status. You still need a model that supports structured outputs, such as `claude-opus-5-6`.